# Worked Example: A Two-Turn Chat with a System Prompt in Go

Suppose a Go program using the Anthropic Go SDK asks Claude a question, then follows up with more information, and wants a serious tone throughout. The conversation history is held by the program in a `[]anthropic.MessageParam` slice, and the whole slice goes out with each Claude API call.

```go
client := anthropic.NewClient()

system := []anthropic.TextBlockParam{
	{Text: "Be very serious at all times."},
}
messages := []anthropic.MessageParam{
	anthropic.NewUserMessage(anthropic.NewTextBlock("What is my first name?")),
}

message, err := client.Messages.New(context.TODO(), anthropic.MessageNewParams{
	Model:     anthropic.ModelClaudeOpus5_6,
	MaxTokens: 1024,
	System:    system,
	Messages:  messages,
})
if err != nil {
	panic(err)
}

messages = append(messages, message.ToParam())
messages = append(messages, anthropic.NewUserMessage(
	anthropic.NewTextBlock("My full name is John Doe"),
))

message, err = client.Messages.New(context.TODO(), anthropic.MessageNewParams{
	Model:     anthropic.ModelClaudeOpus5_6,
	MaxTokens: 1024,
	System:    system,
	Messages:  messages,
})
if err != nil {
	panic(err)
}

for _, block := range message.Content {
	if textBlock, ok := block.AsAny().(anthropic.TextBlock); ok {
		fmt.Println(textBlock.Text)
	}
}
```

The system prompt, the standing instruction about tone, has its own field. `System` on `anthropic.MessageNewParams` accepts a slice of `anthropic.TextBlockParam` values, and this example passes that slice on both calls.

Each call follows the same shape: context first, params struct second, and a message plus an error as the result. Between the calls, `message.ToParam()` turns Claude's reply into a value that fits the history slice. The new user turn is then built from `anthropic.NewUserMessage` wrapped around `anthropic.NewTextBlock`. By the second request the slice has three entries: question, reply and follow-up.

The final loop extracts the text. Blocks in `message.Content` are converted with `.AsAny()` and asserted to `anthropic.TextBlock`, and only the ones that match get printed.